# Version timeline: dropped messages and path refusals in Claude Code

Several Claude Code messages depend on the installed version. This timeline helps you decide whether silence, a new refusal or a persistent refusal is explained by the version you run.

| Version | What differs |
| :- | :- |
| v2.1.238 | Earlier versions gave the sending session no report when another session's inbox discarded a cross-session message (a message Claude sends between your sessions). |
| v2.1.251 | Earlier versions re-checked a path's resolution after the permission check only for file writes. |
| v2.1.265 | Upgrade to this version or later if a path refusal appears for every file on Windows inside an AppContainer or restricted-token sandbox. |
| v2.1.273 | Upgrade to this version or later if a read refusal appears on macOS for a file that nothing is rewriting, such as a screenshot dragged into the prompt. |
| v2.1.280 | Earlier versions never showed the `where it leads on disk could not be determined` refusal. |

A path refusal is Claude Code declining a read, write or search because it cannot confirm that the path still leads to the location its permission check approved.

**When silence proves nothing.** On a version before v2.1.238, the lack of a drop report does not show that a message was read. On a version before v2.1.251, a symlink replaced after the permission check could send a read or search to a different location with no message. The parent-directory, through-symlink and symlinked-directory write refusals are the only path refusals of this family that appear on those versions.

**When a refusal is new to you.** The full v2.1.280 text is `where it leads on disk could not be determined (a link on the way could not be examined, or the links do not resolve)`. Claude Code could not trace the path to a final location on disk, for example because its symlinks form a loop.